A volunteer-shift scheduler for food banks is about to go to Anthropic for approval, and its developer is drafting a note for the pilot coordinators: will their login break while everyone waits, and what outcomes are possible?

After a Sign in with Claude (beta) OAuth app is submitted, Anthropic may approve it immediately. If not, the status becomes **In review**, and people on the **Test users** list can continue signing in throughout. Coordinators listed there aren't interrupted.

Anthropic usually sends the result by email to whoever published the app. There are two outcomes. **Active** means that any Claude user can sign in. **Not approved** leaves sign-in restricted to test users, and the way to request another review is to contact Anthropic support.